Two weeks after setting up a workspace in Claude for her team's data pipeline, Lena noticed that an answer described a function her colleagues had since rewritten. She started pasting the new versions into each chat by hand.

That workaround is unnecessary. Lena's repository was added to a Claude project through the GitHub integration, and the recommended habit is to refresh the GitHub sync periodically. Two moments matter most: before starting a new analysis, and after major changes to the repository.

She opens the project, finds the repository in project knowledge (the background documents the project's chats share), and selects **Sync now** to fetch the latest changes. Then she asks her question again. Lena now syncs before each review of the pipeline and after each large refactor her team merges.